**Three hundred inspection reports won't fit in one conversation**

An elevator maintenance company wants a yearly summary of recurring faults across three hundred inspection reports. The developer tried feeding them to a single assistant in batches, and the task outgrew the conversation.

Dynamic workflows in Claude Managed Agents (beta, header `managed-agents-2026-04-01`) let an agent take on a task too large for one conversation, such as reviewing hundreds of documents. After turning on the `workflows` setting in the agent's `multiagent` block, the developer describes the work: read every report, then group the faults. The agent that the session runs writes a workflow for that description. A workflow is a program that runs other agents, collects what each returns, and combines the results. Each workflow has its own phases (named stages) and agents, so a different request next month gets a program with its own structure.